If your network has a forward proxy, its address goes into the Helm `values.yaml` of a Claude Enterprise MCP tunnel twice, once for the setup component and once for the tunnel client. The file already has a `tunnel` key, so nest the client setting under it. The entry to add is:

```yaml
- {name: HTTPS_PROXY, value: "http://proxy.example.corp:3128"}
```

Place it under both `setup.extraEnv` and `tunnel.client.extraEnv`.